Two serializations of the same record can mean the same thing and still differ byte for byte:

```json
{"city": "Oslo", "units": "metric"}
{"units": "metric", "city": "Oslo"}
```

If a Claude API prompt embeds the first form on one request and the second form on the next, the prompt cache is invalidated from that spot onward, because its key comes from exact bytes. Reordered JSON keys are one of several small changes with this effect. A new timestamp value or a different entry in `tools` breaks the prefix match in the same way.